An integration planner wants to know where an acquisition target's money comes from and who pays it. One company on her list has no breakdown by business unit, so she wonders what her brief will show for it.

The Revenue Mix & Customer Profile section of the Corp Dev (corporate development) tear sheet has two parts, as defined by the tear-sheet skill in the S&P Global plugin in Anthropic's financial-services repository. The first is a revenue-by-segment table, included if segment data is available, where YoY means year over year:

```
| Segment | Revenue ($M) | % of Total | YoY Growth |
```

The second is a qualitative customer analysis of 2-3 sentences, kept short because it is context for the table rather than a standalone analysis. It sits below the table. When segments aren't available, as with her company, the paragraph takes the table's place.